After a fundraising call, a nonprofit's program director wants to fix a line in the plan and pass the results to a finance colleague who wasn't invited. She needs to know where everything went and who can open it.

Claude Meetings, Anthropic's beta feature for adding Claude to video calls, creates a separate page in claude.ai for each meeting. The page holds the notes, the transcript and anything Claude built. People from her organization who are on the invite can see it and edit what Claude made, so as an invitee she can make the fix herself. For the finance colleague, the meeting can be shared with others in the organization from the page.